**What follows a hook-changed-input denial**

`a hook changed this call's input after auto mode reviewed it` is a Claude Code auto mode denial that usually needs little from you. It arises when a hook or mod alters a call's input after the server's review. Claude can issue each denied call again so that the server reviews it. If a permission prompt opens, answer it. Nothing else is required unless Claude says in its reply that auto mode couldn't check the call.